**Could someone show me how to rename a Workspace and tag it from the command line? I'm on the regular Claude API and would like something I can paste.**

Call the beta Update Workspace endpoint, POST `/v1/organizations/workspaces/{workspace_id}`, with curl. This request sets the name, two tags and the color that represents the Workspace in the Anthropic Console:

```bash
curl https://api.anthropic.com/v1/organizations/workspaces/$WORKSPACE_ID \
    -H 'Content-Type: application/json' \
    -H 'anthropic-version: 2026-10-21' \
    -H "Authorization: Bearer $ANTHROPIC_API_KEY" \
    -d '{
          "display_color": "#6C5BB9",
          "name": "Workspace Name",
          "tags": {"env": "prod", "team": "platform"}
        }'
```

The body can also set `external_key_id` (an `ekey_` ID for a customer-managed encryption key configuration) and `user_profile_id` (a `uprof_` ID). Neither can be replaced or removed once set, so include them only when you intend a permanent attachment. Both are optional and unnecessary for a rename.